**`agent.thread_message_received` as seen on the primary thread**

`agent.thread_message_received`, when it appears on the primary thread's stream (`/v1/sessions/{session_id}/events/stream`) of a Claude Managed Agents (beta) multiagent session, means a subagent sent the primary thread's agent a report or a question. Three fields describe it: `from_session_thread_id` identifies the subagent's session thread, `from_agent_name` gives the subagent's name, and `content` holds the message itself.